A dental supply distributor has an older automation in which Claude clicks through an inventory application. A new maintainer finds a cost note of "about 4,500 tokens of overhead" and cannot reconcile it with the project, which still uses an earlier tool version.

Computer use overhead on Claude Platform depends on the version declared. For the earlier versions, `computer_20251124` and `computer_20250124`, two figures apply. The system prompt grows by 466–499 tokens, and each tool definition takes about 735 input tokens, a number measured with `computer_20250124`.

Those two numbers do not describe `computer_toolset_20260801`. The figure of about 4,500 input tokens belongs to that toolset when it is declared with its default members. The maintainer should check which identifier the requests declare and use the matching figures in the estimate.